A data engineer named Hana is designing a warehouse table with one row for each file attached to Claude chats at her retail company. She guessed at columns from one sample response and worries that she missed some.

Her rows come from Get file metadata in the Claude Compliance API (`GET /v1/compliance/apps/chats/files/{claude_file_id}`), and its response has nine fields:

- `id`: string
- `claude_chat_ids`: array of string
- `created_at`: date-time string
- `filename`: string or null
- `md5`: string or null
- `message_ids`: array of string
- `mime_type`: string or null
- `purview_sensitivity_labels`: Found, NotApplicable, Unreadable, NotChecked or null
- `size_bytes`: number or null

Hana makes five columns nullable (`filename`, `md5`, `mime_type`, `purview_sensitivity_labels`, `size_bytes`) and stores the two ID fields as lists. The file's bytes are not among the fields; the sibling `/content` endpoint serves those.